Within 30 days of sending a Messages API request on the Claude API, you can look it up and see whether an end customer's user profile ID came with it. This check isn't available for batch, Claude Code, Claude Agent SDK or Claude Managed Agents requests, which aren't listed. Open the request on the **Logs** page in the Claude Console, where an ID that was carried appears as **User profile**.